Direct prompt injection is an attack in which crafted inputs override an AI agent's system instructions. Anthropic's guide "Zero Trust for AI Agents" lists techniques that include explicit instruction overrides, encoding schemes like Base64 or hexadecimal used to bypass filters, and adversarial suffixes, which appear meaningless to humans but influence model outputs. Research cited in the guide shows that algorithmic approaches can achieve 100% attack success rates with prompts that transfer across multiple model families.